The chief operating officer of a private fund manager has three teams asking for help: deal staff screening targets, accountants chasing ledger mismatches, and an onboarding desk reading client paperwork. She wants to know which add-on suits each.

Claude for Financial Services, Anthropic's anthropics/financial-services repository, offers three vertical plugins (bundles of skills and commands by business area) that match. For the deal staff, private-equity adds sourcing, screening, diligence checklists, IC memos and portfolio monitoring. For the accountants, fund-admin adds GL recon, break tracing, accruals, roll-forwards, variance commentary and NAV tie-out. For the onboarding desk, operations adds KYC document parsing and rules-grid evaluation.

Each is added after the core financial-analysis plugin. The repository's agents do not post to a ledger, approve onboarding or make investment recommendations, and every output is staged for human sign-off.